**Since Claude apps gateway on Cloud Run is attached to our VPC for the private database, I'll need Cloud NAT for it to reach Google's endpoints, right?**

No, Cloud NAT isn't needed in the setup the Google Cloud worked example uses. The service is deployed with Direct VPC egress, configured by three flags on `gcloud run deploy`:

```bash
--network="$VPC" --subnet=cc-gateway-subnet --vpc-egress=private-ranges-only
```

These let Claude apps gateway connect straight to the Cloud SQL private IP. Public traffic takes a different route: calls to Google Cloud's Agent Platform endpoints and to `accounts.google.com` go directly to the internet without passing through the VPC.